Status 404 from the Compliance API's Security posture results endpoint is the response for any organization whose Security posture page in claude.ai has been turned off, and it continues until the page is turned on. A key for the parent organization receives the same status. Some organizations also get 404 with the page never turned off and all three availability conditions met: Claude Enterprise, Security posture available to the organization, and the Compliance API enabled on the parent.